**How do I control how many workflow agents are alive simultaneously on self-hosted Claude Managed Agents? And is that per run or per session?**

Both scopes exist, each with its own setting:

- **Per run:** `workflows.max_live_threads_per_run` (`CMA_WORKFLOWS__MAX_LIVE_THREADS_PER_RUN`) defaults to `64`. A dynamic workflow run can have that many agents at once, and its other agents wait.
- **Per session:** `workflows.max_live_threads` (`CMA_WORKFLOWS__MAX_LIVE_THREADS`) defaults to `128`. It limits the agents that all of a session's runs have at once, taken together.

The two settings accept the same range. It starts at `1` and goes up to `2000` when the server uses `store.backend: postgres`, or up to `128` when it uses `memory`. On the `memory` store, the session-wide default is therefore already at its maximum.